When a brand's data is scattered over several platforms, it becomes hard to see the whole business and to make confident decisions. That is the diagnosis offered by Triple Whale in Anthropic's case study about its Claude-powered agents. The company's Director of Product Marketing, Anthony DelPizzo, said the founders met this difficulty themselves while running a brand and believed from the company's origin that AI would solve it.